**Q: If a turn pauses three times, do I append three assistant messages, one per response? And what if `content` came back empty?**

Use a single message. When you resume with Resumable Messages, a Claude API beta that needs the `resumption-2026-10-08` header, all responses belong to one assistant turn. Place the first paused response's `content` in one `assistant` message at the end of `messages`. After each later response in that turn, add its new blocks to that same message.

An empty result is possible because `content` includes only complete blocks. If the paused turn has no complete block yet, don't add an assistant message at all. Keep `messages` unchanged and resend the request with the resumption token from `stop_details.resumption` set in `resumption.token`.